# Configuration review: the old release's files before a downgrade

A pull request restores an earlier release's files for a self-hosted Claude Managed Agents deployment. The deployment uses workload authorization grants (WAG, in beta), in which the server signs a short-lived JWT for an agent and exchanges it at an authorization server for an OAuth token. One `wag` vault credential points at `https://mcp.example.com/tickets`. The reviewer left four comments.

**On `client_id`.** This option was copied into `agent_identity.wag`, but the target release lacks `client_id` under that setting. Such a release can't start with it set, so take it out.

**On `agent_identity.direct.audiences`.** The list contains the authorization server's token endpoint. Remove it, and confirm that the issuer URL is absent as well, for every authorization server. With either value listed, an MCP server could present an agent token at that authorization server as if it were a grant.

**On the allowed hosts.** `mcp.example.com` appears in the `mcp` lists, and the authorization server's host is in `CMA_MCP__ALLOWED_HOSTNAMES`. The host of every `wag` credential and every authorization server stays out of both places in the old release. Should a server then be unable to start because a different setting names those hosts, delete them there too, along with any entry left empty.

**On stale content.** These files were written before the team removed some access and changed the signing key, which is the key that lets its holder sign as any agent. Starting the old release from them could revive that access and the earlier key. Make both changes again in the files first, and only then start the old release.